**The `[Image #N]` chip in Claude Code**

`[Image #N]` is the chip that Claude Code 2.1.83 (March 25, 2026) began inserting at the cursor when an image was pasted. It let the user refer to images positionally within the prompt. In the same release, Claude gained the ability to reference the on-disk path of clipboard-pasted images, which made them usable in file operations.